**`Error 403: Forbidden` in the Claude Desktop Code tab**

`Error 403: Forbidden` is an authentication failure that can appear while you use the **Code** tab, the Claude Code part of Claude Desktop. Signing out and back in from the app menu is the most common fix, for this error and for other authentication failures. Confirm too that your paid subscription is active, on a Pro, Max, Ultra, Team, or Enterprise plan. Your internet connection and proxy settings are also worth checking.